A note reading "acute on chronic systolic heart failure" should yield I50.23, and settling for I50.9 throws away documented detail, which costs as much as inferring detail that isn't there. Stopping at a bare category also fails, because N20, E11, F32 or J45 cannot be billed on its own and each code has to reach full billable length. Both requirements are given to Claude by the icd10-cm-skill, the ICD-10-CM coding skill of Anthropic's Claude for Healthcare plugin.